Safety and brand evals, in Anthropic's "A guide to the anatomy of effective commerce agents" (September 2, 2026), are the cases where a failure costs money or trust. They include attempted injection, attempts to read another user's data, and regulated language, which is checked byte for byte. The guide splits injection into two cases. In user-authored injection, the directive comes from the user's own message. In data-plane injection, it is planted in product names, reviews, or web snippets that arrive via tool results.